To send prompts to the Claude API as a Message Batch from Ruby, wrap each one in a hash with two keys. The message parameters go under `params`, and a label for the request goes under `custom_id`. The array of those hashes is then passed as `requests:` to the Ruby SDK's `client.messages.batches.create`.

```ruby
request = {
  custom_id: "request-1",
  params: {
    model: :"claude-opus-5-6",
    max_tokens: 16000,
    messages: [{ role: "user", content: "Summarize the water cycle" }]
  }
}
batch = client.messages.batches.create(requests: [request])
```